An esports league's match-recap agents use more than one model, yet the address copied from the proxy team's example has a single model name typed into it. The developer considered running one server per model. A self-hosted Claude Managed Agents server with `inference.provider: gateway` can fill in the model ID itself when the request format calls for it.

The shape of `inference.gateway.url` (`CMA_INFERENCE__GATEWAY__URL`) follows `inference.gateway.format`, the request format that the gateway accepts. That setting takes `anthropic-messages`, `bedrock-invoke`, or `vertex-raw-predict`. Under `bedrock-invoke` and `vertex-raw-predict`, the placeholder `{model}` marks the spot in the URL where the model ID goes. The Vertex format adds a rule: the URL must end in `/{model}:rawPredict`.

```yaml
inference:
  provider: gateway
  gateway:
    format: vertex-raw-predict
    url: "https://proxy.example.com/league/models/{model}:rawPredict"
```

Both settings are required, and neither has a default value.